# Entra ID and Okta compared for Claude Desktop bootstrap sign-in

When Claude Desktop uses a separate identity provider with PKCE, it sends the OAuth access token as the bearer to the bootstrap server, the endpoint you host that returns the user's configuration. The server validates the token's audience (`aud`), so the scope you request must yield an audience the server accepts. The values differ by provider.

| | Microsoft Entra ID (token version `2`) | Okta (custom authorization server) |
| - | - | - |
| Scope | `openid offline_access CLIENT_ID/.default` | `openid offline_access YOUR_API_SCOPE` |
| `aud` | your client ID | the audience configured on that authorization server |
| `iss` | `https://login.microsoftonline.com/TENANT/v2.0` | `https://YOUR_DOMAIN.okta.com/oauth2/AUTH_SERVER_ID` |
| JWKS URL | `https://login.microsoftonline.com/TENANT/discovery/v2.0/keys` | `<issuer>/v1/keys` |
| Claim that selects the profile | `roles` | `groups` |
| Redirect port field | empty | set |

A generic OIDC provider takes `openid offline_access` plus your API's resource scope, and its `aud` is provider-specific. In all cases `offline_access` belongs in the scope, because it gives the app a refresh token for renewing silently between launches.

Both providers support the usual layout of one profile per directory group or app role. On Entra you create an app role on the registration, such as `cowork-power-user`, and give it to a group through **Enterprise applications → Users and groups**; the server then reads `roles`. On Okta the custom authorization server carries a `groups` claim, and the server compares against `payload.groups`.

The client-side values go into Claude Desktop on an admin workstation. In the configuration window's **Source** section, the **Bootstrap config URL** card takes the URL (for example `https://YOUR_BOOTSTRAP_HOST/user/bootstrap`) and four Bootstrap OIDC parameters: Client ID, Issuer URL, Scopes and Redirect port. For Entra, the Issuer URL is `https://login.microsoftonline.com/YOUR_TENANT_ID/v2.0` and the Scopes are `openid offline_access YOUR_CLIENT_ID/.default`.